# One Conversation for Questions and Whole Tasks: The Merged Claude Experience

Claude's apps used to separate two kinds of work. Chat and Claude Cowork appeared as distinct options, and a person had to judge which one suited a job before starting it. The new Claude experience joins them into a single entry point. There is no mode to pick: the user states a need, and Claude can decide which tool fits it. Anything that was once possible only in Cowork can now be requested from any conversation.

The merged experience is offered on Pro, Max, and Ultra plans across web, desktop, and mobile, and it is rolling out to accounts in stages. Team and Enterprise plans have it wherever Chat and Cowork unified is turned on.

A short question still receives a short answer. For bigger jobs such as research, reports, spreadsheets, or presentations, the user describes the desired outcome and Claude carries out the steps by itself. It can search the web, read the user's files, run code, and assemble the results. Nobody has to split the job into stages first, and several tasks can be in progress at once. A request such as "Go through these five interview notes and pull out the top themes, with a quote for each" is enough to begin.

Results often come back as finished, editable files: documents, spreadsheets whose formulas work, and presentations that open in PowerPoint. The user can download them for use elsewhere or ask Claude to continue refining them. Charts, diagrams, and interactive visuals can also be built directly inside the conversation.